**Q: If I lock down Allowed network hosts in Claude for Government, that restricts web search and our connectors too, right?**

No, both are outside its scope. Web search routes through the Claude for Government service, and connector traffic isn't governed by the list either. In Claude Desktop, the **Allowed network hosts** egress allowlist controls outbound access from three places:

1. Shell commands and package installs in Cowork sessions, which run in the sandbox virtual machine on the device.
2. Sandboxed shell commands in Code sessions on macOS and Linux.
3. The host-side web fetch tool in Chat and Cowork.

Note the platforms in the second item. Code sessions on Windows have no operating-system-level sandbox, so the setting doesn't confine what their shell commands can reach.